The `## Commerce agent decision record` is a section of a commerce project's `CLAUDE.md` that the commerce-builder command `/add-commerce-flow` reads before adding a flow. It gives the agent's role, the renderer modes, which backend methods are stubs and the v1 index. For a merchant agent it also gives the approval surface and the `require_host_approval` value. The command tells Claude to confirm only what the new flow changes, and to have the user restate the approval entries before any `stage_*` tool, such as `stage_price_update`, is wired.